A design-school instructor, Lucía, runs brainstorming exercises on Zoom's drawing boards and wants to review afterwards how each exercise unfolded. The school's developer offers to pull the sessions, their activities and the activity files, and asks which permissions that takes.

These are the Zoom Whiteboard Archiving endpoints. The granular OAuth scopes reference in the Zoom plugin for Claude, part of Anthropic's knowledge-work-plugins repository, lists a `read` scope (an OAuth permission string) for each of the three:

| Endpoint | Scope |
|---|---|
| List whiteboards sessions | `whiteboard:read:list_sessions` |
| List whiteboard sessions activities | `whiteboard:read:session` |
| Download Whiteboards activity file | `whiteboard:read:archived_file` |

Every one is also listed with an `:admin` suffix, giving `whiteboard:read:list_sessions:admin`, `whiteboard:read:session:admin` and `whiteboard:read:archived_file:admin`. Listing activities uses the singular `session`, which differs from the `list_sessions` scope for listing sessions.